**Which Claude integration is designed for recordkeeping at regulated financial institutions?**

Shield is built for that audience. It uses the Claude Compliance API to capture Claude Enterprise chats, files, projects, and artifacts into compliant long-term storage. The captured content is surveilled with behavioral analytics and NLP-based (natural language processing) risk detection. Regulated financial institutions get an examination-ready recordkeeping and eDiscovery layer for their Claude usage.

Connecting Shield starts with the Primary Owner of the Claude Enterprise organization, the only person who can enable the Compliance API. After that, an access key is created and the instance is connected by following the Shield setup guide.